**Correcting a status picked by mistake**

A developer of a car-wash booking service chose Failed for a security check when she meant Accepted risk. She wants to fix it and asks what becomes of the explanation written earlier.

On the Security posture page in claude.ai, she can attest to the same control again. An attestation records the organization's standing on that control, in fields such as the value, time and account, plus a comment holding the written answer. Attesting again replaces the fields. The earlier comment is kept, replaced, or deleted, so she should not assume it survives.

All of that applies unless the save is refused. If data-handling settings that block comments took effect after a comment was saved, the page hides that comment, and it usually refuses a new save on that control to protect it.